`inferenceCredentialKind: "interactive"` used together with `inferenceGatewayOidc` for the gateway provider is a deprecated combination in Claude Desktop on 3P. The first key selects the credential source, and the second is labelled "Gateway SSO IdP (OIDC)" in the app. Administrators should change the value to `"external-idp"`, but only once every desktop in the fleet is on a release that reads it. The old pairing will keep working, because the app reads it as `"external-idp"`, and no end date has been set.